**Is there a way to make sure Claude's tool calls actually match my schema?**

Yes, through the `strict` flag. In the Claude Messages API, `strict` is an optional boolean on a tool definition in the `tools` array. When it is `true`, schema validation is guaranteed on both tool names and tool inputs. It sits at the top level of the definition, next to `name` and `input_schema`, not inside the schema:

```json
{
  "name": "get_stock_price",
  "description": "Get the current stock price for a given ticker symbol.",
  "strict": true,
  "input_schema": {
    "type": "object",
    "properties": { "ticker": { "type": "string" } },
    "required": ["ticker"]
  }
}
```

The guarantee is tied to the value `true`, so set the flag on each tool that needs it.